A test message is the last step in checking an existing LLM gateway setup in Claude Code, where the gateway is the organization's proxy to the model provider. Once you have reviewed the lines in `/status`, close that menu and send any prompt. The connection works if Claude responds normally and no error appears.